**Design note: work that the Anthropic Python SDK does and work that stays in our code**

Our Python service calls the Claude API with `claude-opus-5-6`. This note records which jobs we delegate to the SDK.

**Tool schemas are delegated.** For tool use (function calling), we write plain functions and apply `@beta_tool`, imported with `from anthropic import Anthropic, beta_tool`. The schema is generated from the signature and docstring, so a function such as `def get_weather(location: str) -> str` carries an `Args:` section that describes `location`.

**The tool loop is delegated.** The tool runner, `client.beta.messages.tool_runner` in the `beta` namespace, makes an API request per iteration. If the response calls one of the tools we passed, the runner invokes it and delivers the result to the model in the next iteration.

**File reading is delegated in async code.** `AsyncAnthropic` has the same `client.files.upload` interface as `Anthropic`. We pass `pathlib.Path` objects because the async client automatically reads `PathLike` contents asynchronously.

**Batch result handling stays with us.** A Message Batch is a group of Messages API requests. We fetch results only after its `.processing_status == 'ended'`, and we check each entry's type before reading its content:

```python
from anthropic import Anthropic

client = Anthropic()
batch_id = "batch_abc123"

for entry in client.messages.batches.results(batch_id):
    if entry.result.type == "succeeded":
        print(entry.result.message.content)
```

**Underscore-prefixed names are off limits unless documented.** The SDK treats properties, methods and modules starting with `_` as private unless its documentation says otherwise. The request identifier `_request_id` is public despite the prefix, so our logging may read it.